Carts up to 35% larger and shoppers 60% more likely to complete a purchase are the outcomes that retailers running shopping agents on Claude had seen, by Anthropic's account. The cart figure is stated as an upper bound, "up to 35%." A shopping agent here means an agent acting for the customer. Anthropic gave both numbers in the changelog entry of Sep 2, 2026 that announced its commerce agents blueprint, a working reference for building shopping and merchant agents.